**Design note: expiry monitoring for a Claude Enterprise MCP tunnel on Helm**

**Question.** Can a team running the MCP tunnel stack on Helm rely only on the warning shown on the tunnel's page in claude.ai?

**Answer.** It cannot. The page warns 30 days before the last valid connect token or certificate authority (CA) expires, which leaves three gaps.

| Gap in the page's warning | Control to add |
| --- | --- |
| The server certificate is never covered. | Alert on failed Jobs of the `mcp-tunnel-cert-renew` CronJob, which runs renewal on Helm. |
| Nothing shows while another install's token or CA lasts longer. | Keep a reminder for each credential's own date. |
| The warning arrives too late for the "Your own CA" option. | Set a reminder more than 90 days ahead of the CA's expiry. |

**Reminders by certificate option.** With the setup token option, read the CA's date from the tunnel's page and replace the CA that setup created before it passes. With "Your own CA", the date is on the same page, but the CA must be replaced more than 90 days early. A warning at 30 days would come at least 60 days after that deadline. Under both options the server certificate's date lives in the install rather than on the page, and the recurring task is to confirm that renewal runs.

**Why CA tracking stays separate.** Successful Jobs from `mcp-tunnel-cert-renew` say nothing about the CA's remaining life, because renewal doesn't check the CA's expiry date. The CronJob alert and the CA reminder cover different failures, so the design keeps both.